The Claude Code VS Code extension shares two pieces of editor context with Claude by default. One is which file you have open, and the other is the text you select. You can therefore highlight a few lines in the editor and ask a question about them in the chat panel, the area where you talk with Claude.